**My shell scripts hit the Claude Messages API with curl. Does the URL change for version 2026-10-21?** I was expecting a new path or a query parameter.

The version goes in a request header. Code that calls the Claude API without an SDK switches by setting `anthropic-version` to `2026-10-21`, and the request goes to `https://api.anthropic.com/v1/messages`:

```bash
curl https://api.anthropic.com/v1/messages \
  -H "x-api-key: $ANTHROPIC_API_KEY" \
  -H "anthropic-version: 2026-10-21" \
  -H "content-type: application/json" \
  -d '{
    "model": "claude-opus-5-6",
    "max_tokens": 1024,
    "messages": [{"role": "user", "content": "Hello, Claude"}]
  }'
```

If your scripts send `2023-06-01` today, replace that value. Release the header change together with your fixes for the breaking changes in `2026-10-21`, and test against the new version before you release.